The `tools` array in the Claude Messages API examples for Microsoft Foundry and Google Cloud (Google managed) holds tool objects with a `name` and an `input_schema`. The schema has `"type": "object"`, a `properties` map where every entry has a `type` and a `description`, and a `required` list, here `["location"]`.

```json
"tools": [
  {
    "input_schema": {
      "type": "object",
      "properties": {
        "location": {"description": "The city and state, e.g. San Francisco, CA", "type": "string"},
        "unit": {"description": "Unit for the output - one of (celsius, fahrenheit)", "type": "string"}
      },
      "required": ["location"]
    },
    "name": "name"
  }
]
```